**Is denying a usage request a permanent "no" for that person?**

*I hesitate to press deny in our Claude Enterprise tooling because I believe it freezes their limit for the month.*

Nothing gets frozen. In the Spend Limits API, `denied` records that an admin declined that particular spend limit increase request. The status is terminal for the request itself, and its `spend_summary` (the member's limit and spend, shown while a request is pending) becomes `null`.

Both routes to a higher limit stay open. The member may send a new request immediately, since only a `pending` request blocks another. An admin may also raise the member's spend limit directly at any time, for example by setting a per-user override with `POST /v1/organizations/spend_limits`, which needs the `write:spend_limits` scope.